**Q: Total beginner with Azure identity stuff. What are the actual steps to call Claude in Microsoft Foundry with a Microsoft Entra login token, and why would I bother?**

There are three steps:

1. Enable Microsoft Entra ID authentication on your Foundry resource, the container that holds your security and billing configuration.
2. Obtain an access token from Entra ID. The Azure CLI command `az account get-access-token` is one way.
3. Send the token with each request in this header:

```text
Authorization: Bearer {TOKEN}
```

The benefit is access control. Entra ID lets you manage who can call Claude through Azure role-based access control (RBAC) and ties into your organization's identity management. API keys are the other supported method, though for Claude Mythos models you should use Entra ID tokens.